The longest-standing members of an Enterprise organization come first when the Claude Compliance API lists personal preferences, because results are sorted by join order, oldest first. A request returns at most 20 results unless another cap between 1 and 100 is given. That cap is the `limit` query parameter, and later pages are fetched with `page`, both on the beta endpoint `GET /v1/compliance/organizations/{org_uuid}/user_preferences`.